**How long do `next_page` tokens last, and can I reuse them?**

*With other APIs I've flipped the sort direction mid-walk and kept the same token. Does the Compliance API's local session messages endpoint allow that?*

No. A page cursor is bound to the session and the sort order it was issued under. Sending it for another session or another `order` returns 400 as an invalid cursor.

Cursors also expire. A walk, meaning one pass through a session's pages, has cursors that last 24 hours from its first page. After that you get 400 Bad Request telling you to restart without the `page` parameter. The restarted walk reflects the current retention boundary, so calls that aged out in the meantime are gone. Local sessions run on users' machines, and the endpoint is for Claude Enterprise organizations.